**`multiagent.coordinator.agents`**

`multiagent.coordinator.agents`, on the `anthropic_beta_agent` resource of the Anthropic Terraform provider, lists the agents that the coordinator may spawn as session threads. It takes 1–20 entries. The attribute's description says an entry is an agent ID string, a versioned `{"type":"agent","id","version"}` reference, or `{"type":"self"}`, which allows recursive self-invocation. After `self` and string forms are resolved, the entries must reference distinct agents, and no more than one `self` may appear.

```terraform
multiagent = {
  coordinator = {
    agents = [
      { agent = { id = anthropic_beta_agent.worker.id } },
      { self = {} }
    ]
  }
}
```